A training coordinator at a logistics firm has noticed that staff ask Claude questions all day, while the online courses the company provides sit in a separate browser tab. She wonders whether the two can be brought together.

The Coursera connector, listed in the Claude marketplace on claude.com, is built for this. Its tagline reads "Transform your prompts into active skill-building." According to the listing, the connector brings an organization's trusted Coursera catalog into the flow of Claude conversations by integrating Claude with that organization's learning content. The material that staff reach through Claude is therefore their own organization's Coursera catalog. The coordinator can find the listing at claude.com/marketplace/plugins/coursera, where an "Add to Claude" link appears under the tagline.